Eric Pelz, Head of Technology for AI at Asana, described how AI changed the company's pace of development in Anthropic's customer story: "What's cool about AI now is doing things we thought would require years of engineering effort, in just a few weeks with a small team; it's catalyzed how fast we can build features to help our customers." The story says Asana's partnership with Anthropic accelerated its AI capabilities.